With per-message effort, an application on the Claude API can use a different effort level from one user turn to the next while the cached prefix stays intact. Effort is how many tokens the model spends; the cached prefix is the earlier part of the prompt held in the prompt cache. In a conversation where some turns are routine and others are hard, the application raises effort only on the hard ones. Settings that turn thinking off may not combine with it, and its restrictions should be checked before use.